**Q: We gave our sellers AI tools, but usage is patchy and I can't see what we're spending. I assume other sales leaders have the same trouble?**

They do, by Anthropic's account. In its September 15, 2026 article "Building an AI-native revenue organization," Anthropic says it hears the same challenges in its conversations with revenue leaders. There are three of them. Half the team barely touches the AI it already has. The best sellers build skills and prompts that no one else uses. Leadership has no visibility into usage and spend. Patchy usage matches the first complaint, and unclear spending matches the third. Spend visibility is also among the setup decisions that Anthropic's guide of the same name says to make before piloting Claude.